The "Invalid skill name" error shows up during upload of a Claude skill whose name contains spaces or capital letters. Anthropic's "The Complete Guide to Building Skills for Claude" gives that as the cause and illustrates it with a wrong and a correct value for the `name` field in the SKILL.md frontmatter:

```yaml
# Wrong
name: My Cool Skill

# Correct
name: my-cool-skill
```

The corrected version is all lowercase and has hyphens where the spaces were.